`deployment.archived`, `vault_credential.archived` and `vault_credential.deleted` are Claude Managed Agents webhooks that can fire even when nobody touched the named resource directly. `deployment.archived` also results from the archival or deletion of an agent. `vault_credential.archived` also results from archiving the vault that holds the credential. `vault_credential.deleted` also results from deleting the vault, in which case it fires once per underlying credential alongside `vault.deleted`. Each of the three fires for direct actions on the resource too.